**Q: Every reorg means redoing team workspaces and their members in the Claude Console. Can a program take that over?**

It can. Call the Admin API, which manages both the workspaces and the members of a Claude Console organization from code.

Your program will be working with this structure. Every organization has a default workspace, and you can add more, for example one per team or environment. An added workspace can have its own members and its own spend and rate limits. Each member holds one organization role, such as admin or developer, plus a role in each workspace they can use.

Sort out access before anything else. A Console Admin API key manages the whole organization, and only an admin can create one.